Version `3.27.0` of `anthropic-java`, the Anthropic Java SDK for calling the Claude API, installs through either Gradle or Maven. Gradle joins the group, artifact and version with colons in one `implementation` line. Maven spreads those values across `groupId`, `artifactId` and `version` elements within a `<dependency>` block. The library requires Java 8 or later.

```kotlin
implementation("com.anthropic:anthropic-java:3.27.0")
```

```xml
<dependency>
    <groupId>com.anthropic</groupId>
    <artifactId>anthropic-java</artifactId>
    <version>3.27.0</version>
</dependency>
```